After choosing a tool and filling in its inputs in the MCP Inspector, the Python MCP SDK's browser tool for testing MCP (Model Context Protocol) servers, a developer clicks a button to run it. Instructions written for version 1 call that button "Run Tool". In version 2, which `mcp dev` now opens, the button to click is named "Execute Tool".